Luca Chang (@LucaButBoring on GitHub), one of the leads of the MCP Tasks and Events Working Group, champions the effort to stabilize Tasks and bring it into the core Model Context Protocol. Tasks is MCP's foundation for durable asynchronous execution. The effort is not finished: it is marked In Progress, and no date for completing it is listed. In the group's charter, the work item appears as "Tasks stabilization and core protocol promotion".